**Can I mint a week-long API key for Claude Platform on AWS by passing a big duration? I'd rather not regenerate it daily.**

No. Short-term API keys for Claude Platform on AWS are created with the token-generator package for your programming language, and the duration you request is only one of three limits. The other two are the expiry of the credential behind the key and a fixed 12 hours. Whichever is shortest sets the lifetime.

A request for seven days therefore yields 12 hours at best. If the underlying credential expires in 3 hours, the key lasts 3 hours. If you request 1 hour, you get at most 1 hour. The other authentication route is SigV4 signing, where the client resolves AWS credentials itself.